**Checking a chronology built by Claude**

A chronology that Claude builds from discovery documents calls for two specific checks by the lawyer. The first is to verify the temporal relationships between events, meaning how they relate to one another in time. The second is to confirm that no key events are missing. These come in addition to the general checks on document numbers, dates and quotes.